Hooks, which run at set points in a session, have two minimum versions to note in Claude Desktop on 3P. Hooks in chats require Claude Desktop 1.52386.0 or later. Marketplace hooks, meaning the hooks of plugins delivered from a marketplace, require Claude Desktop 1.32352.0 or later to run in Code sessions.